Stateless round-tripping describes how server-side summaries are handled on the Claude API: the result is returned through the API response and travels back the same way. The feature that writes these summaries at a token threshold is eligible for zero data retention, abbreviated ZDR, subject to restrictions on Covered Models. It is called threshold compaction and is in beta.